A one-page returns summary that suits an investment committee (IC) deck is one of two outputs prepared for a private equity deal. It is accompanied by an Excel workbook with four components: a tab of assumptions, the returns calculation, sensitivity tables that use conditional coloring, and a summary of the scenarios. Both are specified as the output step of the returns-analysis skill, which Anthropic publishes in its anthropics/financial-services repository on GitHub.